"Show all states" is the third principle of the `design-handoff` skill, which generates developer handoff specs and belongs to the design plugin in Anthropic's GitHub repository anthropics/knowledge-work-plugins. The principle names seven states that a handoff should specify. In the skill's order, they are default, hover, active, disabled, loading, error and empty.